Now and then, a user of a bookkeeping assistant pastes a month of receipts into the chat, 25 content blocks at once, and that turn reprocesses the whole history. The app marks only the final block of each Claude Messages API request for prompt caching.

The cause is a limit of the lookback, the backward search from a `cache_control` breakpoint. It finds only entries that earlier requests already wrote, and it checks 20 positions. When a growing conversation pushes the breakpoint 20 or more blocks past the last write, the window misses that write. The remedy is a second `cache_control` breakpoint closer to that position, added from the start so that a write accumulates there before it is needed. Each breakpoint has its own lookback window, so the second one can find the earlier entry. A request can hold up to 4 breakpoints.